**The (`toolset_name`, `name`) pair as a routing key**

The pair (`toolset_name`, `name`) is what your application should dispatch on when handling Claude API computer use calls from `computer_toolset_20260801`. `name` alone is not enough. A block counts as a computer action because of `toolset_name`, a custom tool in the same request can share a member's name, and a later toolset version can add members. This block routes on `("computer", "cursor_position")`:

```json
{
  "type": "tool_use",
  "id": "toolu_...",
  "name": "cursor_position",
  "toolset_name": "computer",
  "input": {}
}
```